On `agent.query`, the per-turn root span that Office agents export to a custom OpenTelemetry collector, `user.message` holds the first 4000 characters of the user's prompt and `document.url` holds the open Office document's URL. Both are [content] attributes, meaning user-generated data, and both appear on Claude.ai Enterprise and on Bedrock, Vertex AI and gateway deployments. The span also has `session.id` (an opaque session identifier), `agent.selected_model` (the model the user selected for the session), `office.platform` (PC, Mac, OfficeOnline, iOS, Android or Universal) and `office.version` (the Office build number).